**Handoff note: finishing the Security posture feed for our SIEM**

You are inheriting a scheduled job that reads `org_security_control_attestation_updated` activities from the Activity Feed of Anthropic's Compliance API and sends them to our security information and event management (SIEM) system. It uses a Compliance Access Key that covers the organization, with the `read:compliance_activities` scope; `read:org_audit` also works. Each run re-reads the last 4 hours and stores only what is new:

```text
for activity in page.data:
  if activity.id is not in stored_ids:
    store(activity)
    add activity.id to stored_ids
```

**Still to do: the acceptance test.** Ask someone to attest to a security control, meaning they record a statement about one recommended setting or practice. The feed stays empty of these activities until an attestation is made or changed, so the test cannot start earlier. Keep running the loop until the new activity lands in storage. It may take more than one run, because these activities can become queryable late.

Next, run the loop once more. The expected result is that the same activity is not stored again. Consecutive runs overlap, so this second run is what shows that deduplication on `id` is functioning.

**Still to do: alert timing.** Alerts can be based on the moment we stored an activity in place of its `created_at`. Anthropic's page "Detect changes in Security posture" explains that approach, so read it before writing rules.

**Still to do: schema.** If the SIEM team wants the events in the Open Cybersecurity Schema Framework (OCSF), start from Anthropic's "Map Security posture events to OCSF".